A university lab's systems administrator runs an OpenTelemetry Collector in a container and wants it to keep usage logs from Claude Desktop on third-party (3P) on disk. He replaces the container with every upgrade and does not want the saved logs to disappear along with it.

The collector's file exporter writes the logs to a folder, and the folder needs preparing first. Before restarting the collector, he creates `/var/log/claude-otlp` and lets the collector's account write to it. He lets only that account and the people who analyze the files open the folder, since Claude Desktop's records identify the user and, with content capture on, hold content such as what people type and what Claude answers.

Because his collector runs in a container, he puts the folder on a volume that outlives the container. After the restart, `logs.jsonl` in that folder gains lines once someone runs a task or a Code session.